Halfway through the term, Camille stumbles on a UX writing posting that blends her love of language with her design coursework. She already has a career plan from Claude covering three other roles, and she dreads starting over from nothing.

There is no need to rebuild. Claude can revise an existing career plan when priorities shift or a new opportunity appears. It analyzes the new job posting, keeps the plan's structure, and adapts the content to the changed circumstances.

Camille continues her conversation with Claude, shares the posting and writes: "I just discovered UX writing roles that combine my interests. Can you analyze this job posting and update my action plan to include this career path?" The plan she reviews each week keeps its familiar shape, while its content now takes the new direction into account.